**Q: With Claude's memory tool, where does Anthropic keep the notes, and how long before they expire?**

You provide the storage, so both answers are yours to decide. With the Claude API memory tool (`memory_20250818`, no beta header), the developer implements the storage backend and therefore controls what is stored and for how long. The model issues tool calls, and your client carries them out. The client implements six commands: `view`, `create`, `str_replace`, `insert`, `delete` and `rename`. A file-backed handler is one workable design. The Claude Cookbook context engineering notebook of March 20, 2026 uses one so that a second session picks up where the first left off.